`sdk_host.device_id` identifies the device that a call targeted on Claude Code's `claude_code.host.mobile_simulator.action` OpenTelemetry event (v2.1.213 or later), for example a simulator's unique device identifier (UDID) in uppercase. `sdk_host.device_id_kind` states what kind of identifier it is, such as `"udid"`. The ID is absent when Claude Desktop found no device for the call, and on some actions such as `build`. A related attribute, `sdk_host.device_specified`, is `"true"` when the call named a target device and `"false"` otherwise.